**What can I actually do with a session thread in Claude Managed Agents? Read-only, I'm guessing.**

Session threads are not read-only. A session thread is the thread in which an agent of a multiagent session works, and a multiagent session is one whose agent hands work to other agents. Threads support four operations: list, stream, interrupt and archive.

Listing and streaming are the observing half: list the threads to see which exist, and stream one to follow that agent's work. Interrupting and archiving act on a thread, so you can interrupt one agent's thread mid-work or archive a thread that you're done with.